**Q: I assumed MCP elicitation in Claude Code was only forms, but my hook got `"mode": "url"`. What is that?**

Forms are the most common case, but there is a second mode. URL-mode elicitation is what an MCP server uses for browser-based authentication. Your `Elicitation` hook, which runs whenever an MCP server requests user input mid-task, sees `mode` set to `"url"` and a `url` field holding the address:

```json
{
  "session_id": "abc123",
  "transcript_path": "/Users/.../.claude/projects/.../00893aaf-19fa-41d2-8238-13269b9b3ca0.jsonl",
  "cwd": "/Users/...",
  "hook_event_name": "Elicitation",
  "mcp_server_name": "my-mcp-server",
  "message": "Please authenticate",
  "mode": "url",
  "url": "https://auth.example.com/login"
}
```

Branch on `mode` in your script. Be careful with returning `"action": "accept"` here: that skips the dialog, which means the URL is never opened.